**Our app is registered as a public client for Sign in with Claude, so we have no client assertion. I assumed that rules out pushed authorization requests. Is that so?**

It doesn't rule them out. A pushed authorization request (PAR) sends the sign-in values to `https://auth.claude.com/v1/oauth/par` in exchange for a short-lived `request_uri`, and a public client can make one. A client assertion is a short-lived JWT issued by an identity provider, and since a public client has none, it omits the `client_assertion_type` and `client_assertion` fields from the JSON body. The other fields stay: `response_type`, `client_id`, `redirect_uri`, `scope`, `state`, `nonce`, `code_challenge` and `code_challenge_method`. Sign in with Claude is a Beta Service, so endpoints and parameters can change.